The maintainers of a Go invoicing backend prefer to keep beta methods out of production code. One of them wants Claude to return invoice fields in a fixed JSON shape and notices that the convenient version, which hands over a Go struct, calls a method under `Beta`.

The feature involved is structured outputs, which make Claude's response follow a JSON schema and are stable on the Claude API. The beta part in the Claude Go SDK is passing a struct as the schema. That form uses `client.Beta.Messages.New`, where the SDK generates the schema from the struct and unmarshals the reply into it.

The stable method, `client.Messages.New`, works with structured outputs when it is given a raw JSON schema in place of a struct. The invoicing team can stay on `client.Messages.New` by writing the invoice schema as JSON schema, or accept the beta method to get struct handling.